To save effort, an engineer at a library catalog service sets a reminder to dismantle an unused Amazon S3 bucket "once the Console label clears." The label is **Draining**, which in Enterprise Frontier Safeguards (EFS) customer-owned storage, a Claude Platform beta, means that no workspace uses the bucket now but one did.

The label won't clear with time. **Draining** ends in one of two ways: the storage destination is deleted, or the bucket is selected for a workspace again.

Until then, these all stay in place:

- the bucket itself
- its versioning
- its lifecycle rules
- its KMS key
- its IAM roles

If the storage destination can't be deleted, the engineer should talk to the Anthropic account team before removing Anthropic's access.